To stop a 5-minute prompt cache on the Claude API from expiring during a pause, send the same prefix again, unchanged, with output turned off:

```json
"max_tokens": 0
```

Repeat this at 4-minute intervals, starting the timer when the preceding request begins. Such a call is known as a keep-alive request. Anthropic's Claude Fable 5.1 measurements of August 26, 2026 recorded a cache refresh from every one that was answered, and those responses reported no output tokens.